One directory holds all of a bike-share operator's Terraform: networking, databases, and DNS. The team's newest engineer is about to drop in another `.tf` file, downloaded from the Claude Console, to create an Amazon S3 bucket for the rider help assistant.

That file sets up customer-owned storage for Enterprise Frontier Safeguards (EFS), a beta in which a workspace's Sealed Safety Data goes to a bucket you own. It belongs in an empty folder, because Terraform loads every `.tf` file in the folder and would pick up the team's other files too. It also requires Terraform 1.5 or later and version 5 or 6 of the AWS provider, so the engineer checks both.

Before applying, he confirms where he is signed in:

```bash
aws sts get-caller-identity
```

The result must show the AWS account chosen for the bucket.